**Decision guide: does AWS Core cover your database work?**

AWS Core, a plugin found in the Claude plugin marketplace at claude.com/marketplace/plugins/aws-core, is meant for building, deploying, and operating applications on AWS. Besides skills for infrastructure-as-code, core AWS services, and common tasks, it includes database skills. These questions help check whether a database job falls within what its listing describes.

**Are you choosing a database or running one?** Either fits. The listing says the skills "select and operate databases," so it covers both picking a database and operating it.

**What kind of engine do you need?** The listing names seven engine types:

1. relational
2. key-value
3. document
4. wide-column
5. graph
6. time-series
7. in-memory

A need that matches any of these seven is within the range the plugin describes.

**Do you already use a particular database service?** Check it against the services that the AWS Core listing mentions by name. They include Aurora PostgreSQL/MySQL, Aurora DSQL, RDS, Oracle Database@AWS, DynamoDB, DocumentDB, Keyspaces, Neptune, and Timestream. Aurora appears twice, once as Aurora PostgreSQL/MySQL and once as Aurora DSQL.

**Is the database part of a larger application?** The database skills sit in the same plugin as the skills for authoring infrastructure-as-code and using core AWS services, so a project that needs all three kinds of work finds each one named in the AWS Core listing.